Beatrix reconciles spending for an internal platform team. The agent logs gave her a dollar figure per model, but she could not tell which set of prices had produced it, so she emailed engineers to ask. The logs come from the Claude Agent SDK for TypeScript, where each model's entry in `modelUsage` has a `costUSD`. Version 0.3.246 added `modelUsage[*].costBasis`, which reports which price table each model's `costUSD` was computed from. It takes one of three values:

```ts
'list' | 'managed' | 'unknown'
```

Beatrix asks the engineers to upgrade to 0.3.246 or later and to export `costBasis` next to `costUSD` for every model. She then groups her spreadsheet by that column and reviews the `'unknown'` rows separately.